**Decision guide: where work with Claude should happen on a human-agent team**

Tools like Claude Tag let humans and agents work in one workspace toward a team's shared goals. Anthropic's article "Building effective human-agent teams" (June 24, 2026) likens this to a multiplayer game, with teams of humans setting strategy and Claude executing. Its guidance helps sort four common cases.

**The team's agents will need this information.** Put it in text the team makes searchable, such as Slack, code, docs or meeting notes. Agents draw their understanding entirely from that text, and they gain nothing from private messages, hallway conversations or restricted documents. In the article's words: "For an agent, if it's not written down and accessible, it doesn't exist."

**Several people need the same result.** Give the job to a multiplayer agent, meaning an AI model that works with many humans at once. Metrics tracking is Anthropic's common case: the agent does it once, and everyone sees the same numbers. The article warns that when roles are unclear, people run fleets of personal AIs on the side, which duplicates work and fractures the team's context.

**The decision is among the most important ones.** Leave it to a person. Humans often work in the same threads as agents, but they hold the roles only humans can hold, so that human judgment is applied to such decisions.

**The interaction is sensitive and must stay between one human and AI.** Send @Claude a direct message with Claude Tag, or use the Claude.ai or Claude Cowork application. Claude gets access to private information through your personal MCP connectors, and what you say and share stays private.